A documentation generator on `claude-opus-5-6` hits `max_tokens` just after asking to read a file. The response ends with a `thinking` block reading `This part of the response was interrupted before it finished.` The developer's workaround deletes that block before retrying.

The block is a progress update (beta) that stands in for unfinished work, and it should stay. The text appears in this form with thinking `display` set to `"updates"` or `"summarized"`. Such a block can also follow a stop on `model_context_window_exceeded` or `stop_sequence`.

Continuing takes two steps on the Claude API. First, send the assistant message back unchanged, including the stand-in block. Second, add a `user` message with a `tool_result` for each `tool_use` block in that assistant message. If the message holds two `tool_use` blocks, the `user` message needs two `tool_result` blocks.